**`anthropic.tool_use` and `anthropic.mcp_tool_use` spans in Managed Agents**

Two Claude API span names mark tools that ran during a Managed Agents turn. `anthropic.tool_use <name>` represents a tool from the prebuilt toolset that the API executed in the environment, the container where the agent's tools run; a bash call appears as `anthropic.tool_use bash`. `anthropic.mcp_tool_use <name>` represents an MCP tool and carries the attribute `anthropic.mcp.server.name`. Both are API spans, so they arrive only through a telemetry destination set up in the Console. API tracing is in beta and available on the Claude API only.